"Transcription Bot (Linux)" is a use-case guide in the partner-built Zoom plugin for Claude, which lives in the GitHub repository anthropics/knowledge-work-plugins at `partner-built/zoom-plugin/skills/general/use-cases/transcription-bot-linux.md`. It describes how to build a production-ready transcription bot with the Zoom Meeting SDK for Linux. The bot's job is to transcribe Zoom meetings automatically. The Zoom plugin itself is a Claude plugin for planning, building, and debugging Zoom integrations.